Some MCP app widgets exist only to show something, for example a revenue chart or a preview, and have no user choice to report back to the chat. Such a widget has no use for `sendMessage`, the call that puts a message into the conversation, so it draws its output and does nothing more. The widget-templates reference in the `build-mcp-app` skill (mcp-server-dev plugin, anthropics/claude-plugins-official repository) names this shape "Display-only (chart / preview)" and says these widgets "render and sit there."